A product manager at a small software firm hears a colleague dismiss AI coding tools as lab experiments that nobody trusts with customer-facing work. He wonders whether that view is out of date and looks for a published position he can bring to the next planning meeting.

Anthropic takes a position on this in its 2026 Agentic Coding Trends Report, a guide on claude.com. The report states: "In 2025, coding agents moved from experimental tools to production systems that ship real features to real customers." Coding agents are AI systems that carry out software development work. The sentence places the change in 2025 and describes the result as features delivered to actual customers.

In the meeting, the manager can quote the line exactly and say that it is Anthropic's account of 2025, offered as background to the eight trends the report predicts for 2026.